# Worked Example: Moving a Federation Rule Workspace Script Off an Admin API Key

An administrator is writing a script against the Claude API's beta organization endpoints. The script should list the workspaces of a federation rule, add one, and remove another. The first draft authenticates with an Admin API key, which none of these endpoints accept.

**Step 1: replace the credential.** The calls require an OAuth access token with the `org:admin` scope. The administrator gets one by running:

```
ant auth login --scope org:admin
```

A workload identity federation (WIF) rule is the other possible origin of this token.

**Step 2: list.** The script starts with List Federation Rule Workspaces, substituting the rule's identifier for `{federation_rule_id}`:

```
GET /v1/organizations/federation_rules/{federation_rule_id}/workspaces
```

**Step 3: add.** Add Federation Rule Workspace has the same path as the list call. Only the method in the request line changes, from `GET` to `POST`:

```
POST /v1/organizations/federation_rules/{federation_rule_id}/workspaces
```

**Step 4: remove.** Remove Federation Rule Workspace switches to `DELETE` and appends the workspace's identifier as `{workspace_id}`:

```
DELETE /v1/organizations/federation_rules/{federation_rule_id}/workspaces/{workspace_id}
```

**Check before running.** The administrator confirms that steps 2, 3 and 4 each use the `org:admin` OAuth access token. The requirement is identical for the `GET`, `POST` and `DELETE` requests, so any step still relying on the Admin API key is using a credential that the endpoint does not accept.